**Questions and answers: real-time data, dashboards, and schedules in Allium for Claude**

*What does the Allium connector cover in real time?*
Allium's listing in the Claude marketplace says the blockchain data connector has real-time APIs for token prices, wallet balances, holdings P&L, and Hyperliquid markets. P&L stands for profit and loss.

*What kinds of requests does the listing suggest?*
It gives three examples: "Show this wallet's holdings and P&L," "Chart ETH's price over the last 90 days," and "Compare DEX volume across chains this month." The wallet request shares its subject with the holdings P&L coverage, the ETH request concerns a token's price, and the third is about DEXes, meaning decentralized exchanges.

*Can a result be kept after the question is answered?*
Yes. Results can be saved as Explorer queries, and users can add charts and build dashboards.

*Which tools deal with dashboards?*
The listing names three. They are `search_dashboards`, `read_dashboard`, and `delete_dashboard`.

*Is there a way to have data refreshed on a schedule?*
Scheduling refreshes is among the capabilities that the listing describes. The two tools with schedules in their names are `list_query_schedules` and `delete_query_schedules`.

*How is work passed to other people?*
The listing says that users can share public links. Sharing is the last item in its sentence on handling results, which reads: "Save results as Explorer queries, add charts, build dashboards, schedule refreshes, and share public links."